**Changing scheduled work that a teammate set up**

You may see Claude posting a scheduled digest that a colleague requested and want to adjust it. As a member of that channel you can, and you can also ask for the list of everything scheduled there. The posts themselves are visible to the whole channel too. All of this follows from one rule in Claude Tag: a routine, its name for a recurring scheduled task, belongs to the channel.